Members report that a plugin's skills do not work, yet its content scan and installation settings check out. With those excluded, the fix follows the pin, which fixes a plugin to a chosen served version. Unpinned plugins need the same files uploaded again. Pinned ones need a new version and then `served_version_id` pointed at it; uploading alone or reselecting the current version registers nothing. Any failed upload may be behind this, and the Claude Plugins API has no field that reports it: incomplete skill registration.